TreppMCP is a connector from Trepp that is listed on the Claude marketplace, where its page carries an "Add to Claude" link. It brings Trepp's data, analytics and market intelligence directly into AI workflows. The listing names four areas of coverage: CRE (commercial real estate), CMBS (commercial mortgage-backed securities), CRE CLO (commercial real estate collateralized loan obligations) and Lending.